Forum posts from anonymous players feed the balance-report agent of a trading-card game maker, and the same workspace holds next season's card list. The developer wonders what a malicious post could achieve.

A post carrying hidden instructions is a prompt injection. In a self-hosted Claude Managed Agents (beta) sandbox, a prompt-injected agent can send what it reads to any address that its sandbox can reach. Under the default network policies of the `cma-sandboxes` Helm chart, that covers the public IPv4 internet, minus private ranges, the cloud metadata server, and `egress.clusterCIDRs`.

On GKE with Dataplane V2, setting `egress.mode` to `fqdnGke` limits connections to port 443 on the hosts in `egress.fqdnGke.hosts`. Gaps remain even then. A sandbox can still send data out inside DNS lookups, and `api.anthropic.com` is another possible way out.